**Q: I assumed made-up answers were a flaw only in older or weaker chatbots. Why would Claude, a frontier model, do it too?**

Being at the frontier does not exempt a model from this. Producing incorrect or misleading information, known as "hallucinating," is a byproduct of some of the current limitations of frontier Generative AI models, and Claude belongs to that category. The limits show up in concrete ways: in some subject areas Claude may lack the most up-to-date training information, and it can present convincing quotes that are not grounded in fact. Anthropic therefore advises against treating Claude as a singular source of truth.